Copyright is the reason a tiered math lesson cannot copy certain curriculum wording. Problem contexts, activity narratives and cool-down prompts taken from one publisher's materials have to be recast as original content, and student-facing text may not be repeated word for word. The curriculum concerned is Illustrative Mathematics (IM), and the instruction to Claude appears in the math reference file of Anthropic's `k12-lesson-differentiation` skill.